`sandbox_egress_restricted` is an error code that Get Tunnel Certificate, the deprecated Claude Admin API endpoint for retrieving an MCP tunnel certificate, can return. It arrives with HTTP status 403, and the code is the value of `error.details.error_code` in the response body. The endpoint can also return the general HTTP errors that any method may produce. It will be removed after a migration window, with `/v1/tunnels` on the Claude API superseding it.